Every morning a small Go job at Luis's tour company asks Claude about the weather in Tokyo. He has a working `weatherTool` and cares only about the end result, not the exchanges along the way.

The Anthropic Go SDK covers this with a tool runner, an object that manages the loop between Claude and the tools. `client.Beta.Messages.NewToolRunner` takes a `[]anthropic.BetaTool` and an `anthropic.BetaToolRunnerParams`, whose `BetaMessageNewParams` field holds the model, token limit and messages. A single call to `RunToCompletion` then runs the entire conversation and returns a message and an error.

```go
tools := []anthropic.BetaTool{weatherTool}

runner := client.Beta.Messages.NewToolRunner(tools, anthropic.BetaToolRunnerParams{
	BetaMessageNewParams: anthropic.BetaMessageNewParams{
		Model:     anthropic.ModelClaudeSonnet5_6,
		MaxTokens: 1024,
		Messages: []anthropic.BetaMessageParam{
			anthropic.NewBetaUserMessage(anthropic.NewBetaTextBlock("What's the weather in Tokyo?")),
		},
	},
})

message, err := runner.RunToCompletion(context.Background())
```

Here `weatherTool` is a `BetaTool` built with the `toolrunner` package.